**Decision guide: what to do before anthropic.skilljar.com closes**

The site anthropic.skilljar.com, where Anthropic used to host its courses, closes in early December. Sign-in, course history and certificate downloads all end there at that point. The right preparation depends on what you have on the old site.

**You have finished courses and certificates.** Import your history into Claude Academy, Anthropic's home for learning, before the closure. All certificates and nearly all courses come across, and each certificate appears as a completion badge bearing its original date. If you also want the PDF versions, save them from the old site while you still can.

**You are partway through a course.** Your place in an unfinished course is not carried over by the import, which leaves a choice between two options:

- *Finish it on the old site.* Do this at least two days before the site closes, and the course will show as completed in Claude Academy. That holds even if you have already imported.
- *Start it again in Claude Academy.* This is the option when you can't finish ahead of that two-day margin.

**Your company is in Anthropic's partner program.** Keep using the partner training site, anthropic-partners.skilljar.com. It is a different site, and the closure of anthropic.skilljar.com doesn't affect it. If your company's email domain was allowlisted for partner access on Skilljar, that access is not automatically enabled on Claude Academy.